Everything a surveying firm's report-formatting agent needs is already on disk: measurement files and a template. Its developer wants it to read, write and run scripts, never to look things up online, and to have each action assessed without a person watching all of them.

Claude Managed Agents recommends exactly this as the starting point for its built-in tools. The `tools` array holds:

```json
{
  "tools": [
    {
      "type": "agent_toolset_20260401",
      "default_config": { "enabled": true, "permission_policy": { "type": "auto" } },
      "configs": [
        { "name": "web_fetch", "enabled": false },
        { "name": "web_search", "enabled": false }
      ]
    }
  ]
}
```

`default_config` enables the tools and sets `auto`, under which the server evaluates each call and runs it, denies it or pauses for approval, so the application still needs to answer pauses. The two `configs` entries disable the web tools, which a bare toolset would enable, leaving `bash`, `read`, `write`, `edit`, `glob` and `grep`.